Two consultants spend an afternoon in a chat with Claude, working out recommendations for a logistics client. By four o'clock they agree on the argument, but the client expects slides the next morning, and neither wants to retype the discussion into a separate slide program.

Gamma addresses this gap because it is connected natively to Claude. Gamma is a visual communication platform sold through the Claude Marketplace, and its listing there says the native connection lets teams "go from conversation to a client-ready deck in one motion." In practice the consultants would create the deck directly from Claude with the Gamma connector, the link between the two products, rather than copying their conclusions elsewhere. The phrase "client-ready" is the listing's own description of the output, so it records what Gamma claims for the connection.